**`multiagent_20261001`: what an advisor change needs**

`multiagent_20261001` is one of the types that an agent's `multiagent` block can have in Claude Managed Agents (beta). It affects how you change the model of the advisor, the second model that the agent consults. For this type, the update needs just two parts of the block: its `type` and its `advisor` setting (`Advisor` in C# and Go). The agent keeps every other setting in the block. Retrieve the agent first to confirm the type, because a `coordinator` block follows a different rule and must be sent whole.